**Q: Our company's data is scattered across a bunch of systems that don't talk to each other. How much is that going to hold us back with AI?**

It could be the main obstacle. The 2026 State of AI Agents Report calls context, meaning the information an AI system is given to do a task, "the real bottleneck." It warns that companies with fragmented or siloed data will struggle to unlock sophisticated AI use cases. For some organizations, the report says, costly data modernization and investments to surface contextual information may be the primary bottleneck for AI adoption. The reasoning rests on Anthropic's 2025 Economic Index, which found that complex tasks required disproportionately more context to execute well.